**Microsoft Foundry and the other Messages API-only listings for custom tools**

Microsoft Foundry offers custom tools (tools that a developer defines for Claude) on all models, and the Messages API is the only API listed for them there. Amazon Bedrock (bedrock-runtime) and Claude Models on Google Cloud (Google managed) have the same listing. A second group has both the Messages API and Managed Agents available for custom tools, again on all models: the Claude API, Amazon Bedrock, Claude Platform on AWS and Claude Models on Google Cloud (Anthropic managed).